**Separate GitLab jobs for review, implementation and refactoring**

One project may want Claude to review merge requests, implement features and refactor code, each with different instructions. The beta Claude Code GitLab CI/CD integration supports this by letting different jobs use different prompts. Define a job per task in `.gitlab-ci.yml` and put the wording for that task in its command:

```yaml
script:
  - claude -p "Review this MR"
```

These task-specific instructions are called custom prompts, and they reach Claude through the `-p` flag.